**Q: What exactly gets deleted when I remove a Slack channel from Claude Tag? Will our team lose its Slack history?**

Your Slack history is safe: the channel in Slack and its messages are unchanged. What disappears is Claude Tag's data for the channel. Remove Slack Channel in Anthropic's beta Organization API works in two stages:

```
DELETE /v1/organizations/claude_tag/slack_channels/{id}
```

The channel's stored settings and its Bundle Targets are deleted at once. After that, in the background, the channel's sessions and their transcripts, its memory, its routines and the artifacts published from it are deleted too. None of this data can be restored once it has been removed.